An example async tools conversation on the Claude Messages API, with `claude-opus-5-6` and a `run_tests` tool that takes 4 minutes, runs in three requests. Request 1 holds the user's task, and Claude calls `run_tests`. Request 2 adds, right away, a result for that call with `status: "running"`, and Claude says that the tests are running and calls `wait`. Request 3 is sent when the tests finish and adds a result for `wait` plus a second `run_tests` result with the outcome. Claude then reports which test failed.